**Q: We love the savings from dropping to an older Claude model mid-chat, but our product relies on the model remembering its earlier reasoning. Can we have both?**

Not when the older model cannot read the newer model's `thinking` blocks. The Claude API drops blocks that the current model cannot read, so you have a routing choice to make. If every turn needs the earlier reasoning, keep the conversation on the model that produced it and change models only at conversation boundaries, when a new conversation starts. If the product needs the older model on certain turns, accept that those turns run without the newer model's reasoning. Editing the history is not the fix in either case. Keep sending the same `messages`, thinking blocks included, and watch for `model_binding_mismatch` entries to see which turns were affected.